Greta volunteers as secretary for a sailing club and has inherited years of minutes, race notices and membership forms as PDFs with unhelpful names. She wants to know whether a Claude add-on handles filing as well as editing.

The PDF.net plugin for Claude includes ten library and file tools, which are named actions in its marketplace listing. They are `list_document_tree`, `find_in_documents`, `create_folder`, `move_resource`, `rename_resource`, `delete_resource`, `import_file_from_url`, `download_pdf_document`, `open_pdf_document_manager` and `get_profile`. Together they make up half of the plugin's 20 tools. The listing says the user's pdf.net library connects directly to Claude and can be organized into folders. Greta could keep the club's files in that library and ask in the chat for folders by year.